**Q: When does the Marketing plugin's email sequence design say to hold an email back from someone?**

The email-sequence skill, in the Marketing plugin of Anthropic's knowledge-work-plugins repository, covers this with suppression rules, which are conditions under which an email should not be sent. It names three. An email is held back if the recipient:

- is already in another active sequence,
- has unsubscribed from marketing, or
- has contacted support in the last 48 hours.

Any one of the three is enough to stop the send. Suppression rules form part of the skill's sequence logic, alongside branching conditions, exit conditions and re-entry rules.